A quantitative researcher is testing a trading rule on past oil inventory figures. He worries about hindsight: the test should use the numbers as they stood in an earlier release, since those were the ones a trader could have seen.

The timeseries library in the Energy Aspects connector for Claude is relevant to this problem. A timeseries is a sequence of figures recorded over time, and this library covers five subjects: supply, demand, inventories, flows, and prices. It also supports point-in-time queries against historical releases. A point-in-time query asks for data as of a past release, which is the view his test needs. Inventories are among the covered subjects, and prices are too, so both sides of his rule fall within the library's scope. Among the connector's four tools, the one named for timeseries is `get_timeseries_data`.